**`--push-outcome-on-release` and archived, deleted, or manually released sessions**

The `--push-outcome-on-release` push, which a Claude Code self-hosted runner attempts for a session's outcome branches before release, can't be counted on when someone archives or deletes the session, or releases its runner from the session's menu. To save those commits, push `HEAD` to a rescue branch from a `post-session` hook. Write the hook so that it pushes even when nothing is uncommitted. Self-hosted environments are in public beta on Team and Enterprise plans.